A classroom aide who runs the copier needs a two-sheet worksheet to come out as exactly two sheets, in the right order. The `k12-lesson-plan-creation` skill in Anthropic's anthropics/k12-teacher-skills repository handles this through `rendering/claude-artifact.md`, which makes every printed page its own fixed US-Letter artboard on the Design canvas. Each artboard measures 816 × 1056 and stands for one sheet of paper, and the artboards are laid out left to right in reading order.

Claude names each artboard for its document and page number, so the aide's worksheet would appear as:

```
student_materials-p1
student_materials-p2
```

The plain name of the document serves as the artboard's title. Student pages and the observation template, the sheet a teacher writes on during class, are always fixed pages and never tall or flowing ones.